Waiting work in a self-hosted Claude Managed Agents deployment with `store.backend: postgres` is found by polling: any server that has a free turn slot checks the database at a set interval. An operator who wants more frequent checks than the default `1s` can shorten the interval, for example to `200ms`, but not below `50ms`. The interval is configured as `scheduler.claim_poll_interval`, whose environment variable is `CMA_SCHEDULER__CLAIM_POLL_INTERVAL`.